Suppose a parent company and its subsidiary are both customers of your Claude-based product, and only the parent appears on Anthropic's list for zero data retention (ZDR). The parent's match leaves the subsidiary uncovered unless Anthropic gives written confirmation, because each legal entity needs its own check. Government agencies are treated the same way. For the domain comparison, take the company's primary domain, and disregard an address at `gmail.com` or another personal email domain. These rules apply whenever you match customers against the ZDR eligibility list.